People who want to use Anthropic's proactive agent from a phone can install a standalone app on iOS or Android, and it is also offered on claude.ai. Whichever of these they choose, the usage limits are the same ones that apply to the rest of Claude. The agent offered on these platforms is Claude Duet.